**How did AI actually catch on among Epic's own staff?**

Seth Hain, Epic's SVP of R&D, told Anthropic that it was a very natural progression, because Epic gave everyone at the company the ability to explore AI. Pockets of learning formed, often starting with one individual and then reaching teammates and neighbors. Epic's in-person culture helped: people traded quick ideas in the break room or hallway, and showing a colleague something built over the weekend generated momentum. Epic, the company behind MyChart, eventually created internal tools that let staff see who was using AI and what they were doing with it, so that others could adopt it quickly and try more.